Changing the Microsoft 365 connector's default restriction to No restriction won't let Claude use a Teams write tool that is blocked by default. For an organization that had the connector before those tools launched in September 2026, the control is per tool. An admin opens Organization settings > Connectors, goes into "Microsoft 365", and chooses a setting for each Teams write tool individually.